A team leader at a utility's help desk watches agents spend the minutes after each call typing notes, tagging the subject, and listing follow-ups. She wants to know which of those chores another company has automated. SK Telecom (SKT) built a Claude-powered solution called Post-Call Processing for this work, running Claude in Amazon Bedrock. Anthropic's case study lists four routine tasks it automates: summarization, topic classification, to-do list generation, and sentiment analysis. People stay involved, since the solution maintains human oversight of the results. The stated aim is to streamline the workflow while ensuring quality. Post-Call Processing is one of two solutions SKT deployed, alongside In-Call Assist, which gives agents real-time document search and answers during the call itself.